**Two closed Safety Cases, and only one says `responded`**

*Q: We answered two cases the same afternoon in the same way. Both are closed now, but one file shows `responded` and the other has `"reason": null`. I told my team the second answer never made it. Was I right?*

That conclusion goes further than the file supports. In Enterprise Frontier Safeguards (beta), the Safety Case file that Anthropic keeps in your Case bucket can carry a `null` `status.reason` even while Anthropic holds your team's response. A `status.reason.type` of `responded` confirms receipt, while `null` leaves the question unanswered.

Uploading the second response again achieves nothing, because Anthropic ignores response files written after a Safety Case closes. On Claude Platform, read that case through the Safety Cases API, which always supplies a reason.